**`POST /chat` as the root of an example Managed Agents trace**

`POST /chat` is the application's `SERVER` span at the root of an example OpenTelemetry trace for a Claude Managed Agents session, and it lasts the whole trace. It holds four session event requests (`anthropic.sessions.events.stream`, `anthropic.sessions.events.list` and two `anthropic.sessions.events.send`) plus the Anthropic SDK's `anthropic.custom_tool_use list_issues` span. Three turns appear. One ends with the stop reason `requires_action`, one runs on another thread nested inside that turn, and one starts with the tool result.